Creators who run their business on Kajabi and want Claude to manage it from within that platform can find an integration for this in the Claude marketplace. It is presented under the line "Build and grow your Kajabi business with Claude," and it gives Claude the ability to act directly inside Kajabi. The integration is the Kajabi connector.